**Besides the big ones like HIPAA and GLBA, which other US federal regimes does the privacy-legal triage skill have Claude watch for? Curious whether texting customers or video history would come up.**

Both would. In its federal overlay question, the use-case-triage skill in the privacy-legal plugin of Anthropic's claude-for-legal repository includes a catch-all for "Another sectoral federal regime" and gives four examples. VPPA is named for video-viewing records, CPNI for carrier data, DPPA for DMV records, and TCPA for SMS and call consent. These are offered as examples ("e.g."), not a closed list. If the processing touches any such regime, Claude is to research and cite the specific provision before moving on.